**Pre-launch checklist: file staging and credentials for self-hosted Managed Agents**

Go through these items before sending real traffic to a Claude Managed Agents self-hosted environment that launches one sandbox per session from a spawn script or SDK poller. The feature is in beta under the header `managed-agents-2026-04-01`.

**Staging**

- [ ] The spawn script or `--on-work` handler calls `GET /v1/sessions/{session_id}` to learn which files a session needs. Code that searches the claimed work item for `metadata` finds nothing, because the item includes the session ID and omits the metadata.
- [ ] Every download or checkout completes before any tool runs, and the files land in the working directory.

**Credentials for creating a test session with cURL on the Claude API**

- [ ] You have chosen a credential. An access token from Workload Identity Federation works, and the API takes others as well, such as an API key.
- [ ] For the token route, federation is configured with its default scope, `workspace:developer`.
- [ ] Your workload's identity token has been exchanged for an access token, and the cURL request reads the result from `ANTHROPIC_AUTH_TOKEN`.
- [ ] `ANTHROPIC_AUTH_TOKEN` exists only in the shell that runs cURL. The variable wins over your federation settings, so it should not be set anywhere else.

**Final test**

- [ ] Create a session whose `metadata` points to a known file, let your script or handler process the claimed work, and confirm that the file is in the working directory by the time the agent's first tool call starts.